The Compliance API on the Claude Platform is an interface that gives admins programmatic access to audit logs across their Claude Platform organization. Anthropic announced its availability on March 30, 2026, in an article titled "Audit Claude Platform activity with the Compliance API." The logs come through an activity feed that records security-relevant events, such as the creation of an API key or an update to account settings.